# Side by side: `create` and `createStream` in the Anthropic PHP SDK

Both methods send a message to the Claude API with `maxTokens`, `messages` and `model`. They differ in what comes back and in the default time limit.

| | `create` | `createStream` |
|---|---|---|
| Result | One message | Events delivered over Server-Sent Events (SSE) |
| How to read it | Find the text block in `content` | Iterate with `foreach` |
| HTTP client | Any PSR-18 client (the PHP standard for HTTP clients) | One that returns the response body incrementally |
| Default limit | Times out after 10 minutes | Once started, fails after 5 minutes with no data |
| Option that changes it | `timeout` | `streamIdleTimeout` |

Both options are measured in seconds and go through `RequestOptions::with(...)`, on the client for all requests or on one call.

**The non-streaming call**, with a 60-second limit:

```php
use Anthropic\Messages\Model;
use Anthropic\RequestOptions;

$client = new Client();

$message = $client->messages->create(
    maxTokens: 1024,
    messages: [['role' => 'user', 'content' => 'Hello, Claude']],
    model: Model::CLAUDE_OPUS_5_6,
    requestOptions: RequestOptions::with(timeout: 60),
);

$textBlock = array_find($message->content, static fn ($block): bool => $block instanceof \Anthropic\Messages\TextBlock);
echo $textBlock?->text;
```

**The streaming call**, on a client that tolerates 60 seconds of silence instead of 5 minutes:

```php
$client = new Client(requestOptions: RequestOptions::with(streamIdleTimeout: 60));

$stream = $client->messages->createStream(
    maxTokens: 1024,
    messages: [['role' => 'user', 'content' => 'Hello, Claude']],
    model: Model::CLAUDE_OPUS_5_6,
);

foreach ($stream as $event) {
    echo $event->type . PHP_EOL;
}
```

The idle limit concerns a gap with no data on a stream that is already under way. For a client-wide limit on non-streaming calls, the equivalent line is `new Client(requestOptions: RequestOptions::with(timeout: 20))`.